A backend developer sees unexpected behavior from the Claude API and has been searching forums for a contact address. The direct route is inside her Claude Console account:

1. Log in to the Console.
2. Click your initials or name in the lower left corner and choose "Get help."
3. In the support messenger, click "Send us a message" to start chatting with Fin, Anthropic's AI support bot.
4. Click "Accept" and pick the issue from the options shown.
5. Add details when prompted.

Someone with a problem in the Claude app follows the same steps after logging in to a Claude account. A logged-in user of either account type can also skip the menu: the icon in the lower right corner of any Help Center page opens the same messenger.